# Design note: what stays in our network with a Claude Code self-hosted environment

**Scope.** This note follows one Claude Code cloud session through a self-hosted environment, a public beta feature on Team and Enterprise plans that is off by default.

**Components.** The runner is a long-lived process we deploy. It registers with the environment (the named group of our runners), receives a runner token, and polls for sessions. A session is a single Claude Code task that began on claude.ai, in the mobile app, or on another Anthropic surface such as a scheduled task or an agent.

**Flow.**

1. Anthropic's control plane puts the session on the environment's queue.
2. A runner with free capacity claims it and takes a lease.
3. The runner clones the repository into its working directory and spawns a child Claude Code process.
4. The child streams events over HTTPS while the runner goes on polling. Each poll renews the lease and serves as the heartbeat.

**What we gain.** Because the child process runs inside our network, it can reach internal services, databases, and registries that are not exposed to the public internet. Compilers, SDKs, and internal CLIs pre-installed in the runner image are there when each session starts.

**Where data lives.** Repository checkouts and build artifacts remain on infrastructure we control. Session content does not stay local: it still goes to `api.anthropic.com`.

**Failure behavior.** A runner that stops polling loses its lease after about 60 seconds. Handover is not immediate, since requeuing the session for another runner can take the server a few minutes and sometimes longer.